**Python SDK: safest way to tell whether a finished stream can be continued?**

Test in stages. In the Claude API's Resumable Messages beta (`betas=["resumption-2026-10-08"]`), first confirm that `stop_details` exists on the final message. Next, match its `type` against the three stops that can pause a turn. Finally, read `resumption` and require the type `"available"`:

```python
paused = stream.get_final_message()

resumption = None
if details := paused.stop_details:
    match details.type:
        case "max_tokens" | "server_timeout" | "pause_turn":
            resumption = details.resumption

if resumption and resumption.type == "available":
    ...  # send the resuming request with resumption.token
```

The last condition matters because one of those three stop types alone doesn't guarantee a token. Send the resuming request only when that `if` passes.